"5-hour limit reached - resets [time]" is the blocking error message that Claude shows once a user has hit their plan's usage limit for a five-hour session. It follows the earlier warning, "Approaching 5-hour limit." The [time] placeholder is filled in with the reset time, which tells the user when Claude can be used again. Paid users who have usage credits enabled in Usage settings see a slightly different message instead.